**Output of the `Monitor` tool (Python Agent SDK)**

`Monitor`, the Claude Agent SDK tool that runs a background source and passes its events to Claude, returns four keys in Python. `taskId` identifies the background monitor task. `timeoutMs` gives the effective deadline of the watch in milliseconds. `persistent` is False, since every watch has a deadline. `keptInSandboxByCheck` is typed `bool | None`.

```python
{
    "taskId": str,
    "timeoutMs": int,
    "persistent": bool | None,
    "keptInSandboxByCheck": bool | None,
}
```